`drop_block_probe.py`, the replay script of the Claude API preserved-thinking migration workflow, always sends the beta header `thinking-binding-controls-2026-08-01` and sets the enforcement field:

```json
{"thinking": {"type": "adaptive", "block_binding": {"prefix_mismatch_behavior": "drop_block"}}}
```

A request that sets `thinking.block_binding.prefix_mismatch_behavior` never gets `thinking_mismatch_allowed` entries, the type that reports a failed block passed through unenforced. If one shows up in `input_transformations` anyway, the probe concludes that the field was stripped on the way to the API. It then counts that turn as not evaluated and marks the run inconclusive.